**Q: Surely evals come at the end? My plan was to polish the Claude prompt first and decide how to measure it once it's finished.**

Reverse the order. Prompt engineering for Claude presumes that three things already exist: clearly defined success criteria for your use case, ways to test empirically against those criteria, and a first draft prompt to improve. Your plan covers only the draft. If any of the three is missing, Anthropic advises spending time to establish it first, so pause the polishing and work out what success looks like and how you will test for it. Anthropic's guide "Define success criteria and build evaluations" has tips and guidance for that work. Return to the prompt when the criteria and tests are in place.